# Troubleshooting forked and stored sessions (Claude Agent SDK, Python 0.1.51+)

These entries apply to the `claude-agent-sdk` package, version 0.1.51 or later.

**"I called `fork_session()` and got no reply from the agent."**
Forking writes a new transcript and does not run anything. Resume the fork through `query()` and read the text from the `ResultMessage`. Below, `fork` is the value that `fork_session()` returned, `DEMO_DIR` is the project directory, and the loop belongs in async code.

```python
MODEL = "claude-haiku-5-5"

resume_opts = ClaudeAgentOptions(
    model=MODEL,
    cwd=DEMO_DIR,
    max_turns=1,
    allowed_tools=[],
    setting_sources=[],
    permission_mode="default",
    resume=fork.session_id,
)

async for msg in query(prompt="Try a different approach.", options=resume_opts):
    if isinstance(msg, ResultMessage):
        print(msg.result)
```

**"The fork includes turns that I wanted to drop."**
The whole history is copied unless you set a stopping point. Look up the UUID of the last message to keep with `get_session_messages()[i].uuid` on the original session, then give it to `fork_session()` as `up_to_message_id`. That message is included in the fork, and later ones are not.

**"Conversations from the Claude Code CLI show up in my list."**
That is expected. `list_sessions()`, `get_session_messages()`, `rename_session()`, `tag_session()` and `fork_session()` work directly on the files in `~/.claude/projects/`, which are the same transcripts that the CLI writes. For the same reason, none of them needs the agent subprocess to be running.

**"A session from my laptop is missing on my server."**
Transcripts stay on the local disk of the machine that wrote them. Sharing them across hosts means either syncing the files or indexing session IDs and messages into your own store.